**Q: Which `ip-legal` commands handle enforcement?**

Three commands in the claude-for-legal IP Counsel Plugin do:

```
/ip-legal:cease-desist [context]
/ip-legal:takedown [context]
/ip-legal:infringement-triage [context]
```

The first handles a cease-and-desist letter, either sending one or triaging one that arrived, with the approval routing that your CLAUDE.md requires. That file is the practice profile the plugin writes during its setup interview. The second covers DMCA takedowns in three forms: sending one, responding to a notice you received, or drafting a counter-notice. The third assesses whether an infringement is worth pursuing and, if so, how to pursue it.